Say your reconciliation job reads all committed entries and finds one that the Activity Feed has not listed yet. A brief gap of that kind is expected from the Access Transparency transparency log (beta, Compliance API), because the log is written ahead of the feed. It does not mean the log leaks events ahead of time: an event is added only after it becomes eligible to be served. The timing commitment for the feed itself is that an Access Transparency event shows up within 2 business days of the access.